The error from the upload of a coffee roaster's cupping-notes plugin was a `503`, so the developer assumed that the files were lost. Then she noticed `error_code: "registration_pending"` in the response and wanted to know what exactly was pending.

An upload through the Claude Platform Plugins API stores the files, and the server also registers the new version's skills with claude.ai. Registration is the step that makes those skills usable by members. This error reports that storage succeeded and registration did not finish, so the files exist but the roasting staff cannot count on the new skills yet.

The error also says something about the plugin's state. A plugin becomes pinned, permanently, when `served_version_id` is set to a chosen version, and only an upload to a plugin that is not pinned can return `registration_pending`.